Leila has just begun a postdoc in microbiology and is tempted to drop her whole project folder into an AI chat to see what happens. She has not thought about what role she wants the AI to play or which files it should see.

The Claude Academy course AI Fluency for Scientists (beta) puts that thinking first. Its opening section, "Lay the groundwork," advises scientists to develop a plan before giving an AI their work. The plan covers two things: how they will collaborate with the AI, and what data they feel comfortable sharing with it.

By the end of that section, Leila would understand different approaches for collaborating with AI and would have her own rules for what she wants to share. The course requires no previous AI experience.